Five services sit at Level 1 of the Zoom Windows Meeting SDK, and the tree of singletons that they belong to runs 4 levels deep, as mapped by the Zoom plugin's singleton hierarchy guide in Anthropic's knowledge-work-plugins repository. Custom UI Mode is served by `ICustomizedUIMgr`. `INetworkConnectionHelper` is marked as a leaf because no interface hangs beneath it. The remaining three are `IAuthService`, `IMeetingService` and `ISettingService`. All five are reached from Level 0, which consists of the global factory functions in `zoom_sdk.h`.